**Settings > Billing** on claude.ai is where Claude Max and Ultra subscribers claim their included Claude API credits, and **Organization settings > Billing** is the equivalent on Team plans. In the **API credits** section there, the subscriber selects the Claude Console organization that should receive the credits, and linking it accepts the program terms. Claiming happens in a web browser, even for eligible plans purchased through Claude for iOS or Claude for Android.